Environments, Sessions, Vaults, Credentials and Memory Stores are the five Managed Agents (beta) resources whose SDK clients carry both a `delete` method and an `archive` method. Session Resources, Files, Skills and Memories have `delete` alone. Files and Skills are out of beta and need no beta header. The Python and TypeScript names below sit under `client.beta`:

```
environments            delete, archive
sessions                delete, archive
vaults                  delete, archive
vaults.credentials      delete, archive
memory_stores           delete, archive
sessions.resources      delete
memory_stores.memories  delete
```